Getting the Claude Code Agent's infrastructure onto AWS starts with three setup commands: `npm install` for dependencies, `aws configure` for credentials, and `cdk bootstrap`, which is run only the first time. After that, `cdk diff` previews what will change and `cdk deploy` deploys it. A custom project name and environment can be supplied at deploy time:

```bash
cdk deploy -c projectName=my-agent -c environment=prod
```

These steps make up the Quick Start in the infrastructure README of the archived repository anthropics/riv2025-long-horizon-coding-agent-demo.